A platform engineer named Tunde has read every line of the approval script bundled with his database-migration subagent and wants its approvals to count. Claude Code v2.1.345 or later disregards them in auto mode, because that mode ignores an `"allow"` from a `PreToolUse` or `PermissionRequest` hook defined in a skill, command, or subagent.

The way to lift the limit for a trusted hook is to move it to a settings file. If Tunde's organization blocks his own hooks, he asks an administrator to add the hook to managed settings instead.

The move has two consequences. The hook then runs on every matching call, whether or not the migration subagent is active. A call that the hook allows can also skip the classifier, which reviews actions in auto mode in place of the user.